Retrying is no cure when the Claude API rejects a thinking block as "bound to a different conversation": the same history produces the same 400 `invalid_request_error`. Correcting the code that edited the history also leaves the affected conversation broken for as long as the edit remains in it. What the correction can do is protect conversations that start afterward. The practice that keeps them from failing is to add to the history without changing what was already sent, known as keeping it append-only.